An agent built on Claude writes a weekly rota file for a café chain. One eval gate passed all Friday and failed on Monday with no code change, because its grader compares the rota's dates with the current date.

The wall clock is outside the fixture, the controlled setup that belongs to the eval case. Host repo state and pre-seeded files are other examples of outside influences. None of them may be able to flip the verdict of a grader that a gate depends on, because a grader that escapes its fixture measures the environment and not the agent.

Before round 1 of the `/claude-api hillclimb` workflow, the developer spot-checks each gating grader on two points: that it reads the artifact the agent actually writes, here the rota file, and that nothing outside the fixture can change its result.